**Franklin Templeton and Invesco connectors**

Franklin Templeton's connector in Claude for Financial Advisors provides publicly approved fund and share-class information: performance, fees, NAV (net asset value), holdings, distributions and fund documents. It also supplies Franklin Templeton's published market and investment insights. Invesco takes part in the same Anthropic suite through its Invesco for Advisors connector, which brings portfolio intelligence and practice management insights into Claude.